`data/ca.crt` and `data/tls.crt` are the two certificates produced with OpenSSL in the MCP tunnels quickstart for Claude Platform (research preview). Both use RSA 2048 keys. The first is a certificate authority (CA) with subject `/CN=mcp-tunnel-ca`, key file `data/ca.key` and a validity of 3650 days. The second is a server certificate signed by that CA, with key file `data/tls.key` and a validity of 90 days. The tunnel's proxy terminates inner TLS with the server certificate.